**Low, high, or "let it decide"?**

A garden-planning service has three subscription tiers, and its developer wants the middle tier to let Claude judge for itself when a question deserves working out. He saw the word `adaptive` in a teammate's notes on the Claude API and listed it next to `high` in his table of effort levels for `claude-fable-5-2`.

It belongs in a different column. `adaptive` is a thinking type, not an effort level. Thinking is the work Claude does before it answers, and with adaptive thinking Claude determines for each request whether to think at all. Effort is the separate setting for how many tokens go into the whole response, including how often and how deeply Claude thinks. His table needs one column for the thinking type, where `adaptive` goes, and another for effort, where `high` goes.